`static_bearer` and `mcp_oauth` are the credential types for authenticating Claude Managed Agents (beta) sessions to Model Context Protocol (MCP) servers. Credentials of these types are stored in a vault, a collection that is registered once and referenced by ID. A session receives the vault through `vault_ids` at creation, and each credential is matched to its server by the `mcp_server_url` field.